After months of trials, a maintainer is confident that his early-stage Model Context Protocol (MCP) extension is finished. He would like to move it straight from `specification/experimental/` to `specification/stable/` and save a round of process.

SEP-3392 (created 2026-09-25) forbids that shortcut by default: an extension MUST NOT skip Beta. The one exception is a waiver from the Core Maintainers, and they must grant it by a recorded vote.

Without that vote, his path has two steps. An Extensions Track SEP moves the extension from Experimental to Beta, at `specification/beta/<name>`. A second Extensions Track SEP then moves it to Stable. If he is aiming for the MCP core specification, a Standards Track SEP can promote the extension from Beta or Stable.